**Q: If I register my Google Cloud Storage bucket through the Admin API for Enterprise Frontier Safeguards, does that provision the bucket in my project?**

No. In Enterprise Frontier Safeguards (EFS, in beta), customer-owned storage keeps a workspace's Sealed Safety Data in a bucket in your own cloud account, but the registration call creates nothing in Google Cloud. What it creates is an External Storage: Anthropic's record of your bucket. The Claude Console shows the same record under the name storage destination.

Registration tells Anthropic which bucket you intend to use, so the Claude Console can fill your values into the Terraform commands. The bucket itself comes into existence when you download the Terraform file from the Claude Console and apply it.